`tfcompat`, the breaking-change tool in anthropics/terraform-provider-anthropic, needs three things to run: Go, Terraform 1.15.0 or later, and a second checkout of the provider. From the repository root, the first command below creates that second checkout from `origin/main`, and the second command compares it (as OLD) with the current directory (as NEW):

```sh
git worktree add ../old origin/main
go run -C tools/tfcompat ./cmd/tfcompat -seeds "$PWD/tools/tfcompat/seeds.json" "$PWD/../old" "$PWD"
```